Managing API keys, adjusting workspace settings, administering Claude Console, configuring the Compliance API, administering security keys, and deciding which capabilities are turned on organization-wide are reserved for Owners and Primary Owners on a Claude Enterprise plan. A member with the "Custom" role doesn't gain them through the admin permissions on the role editor's Permissions tab, because custom role admin permissions exclude those areas.